A token can stand for a word, a subword, a character, or, in the case of Unicode, even a byte. It is the smallest individual unit that a language model works with. No fixed number of characters makes up a token for Claude: the figure depends on which model is used and on the language of the text.